**Writing tests for our environment webhooks. Which edge cases emit an event and which stay silent?**

Here is how Claude Managed Agents environment webhooks (beta) behave at the edges:

- An update that changes at least one field emits `environment.updated`. A no-op update emits nothing.
- Archiving emits `environment.archived`, but archiving an environment that's already archived emits nothing.
- Deleting emits `environment.deleted`, and that holds even if the environment was archived beforehand. Nothing is left to fetch afterward, so assert on the event itself.
- An environment's work items emit no webhook events, so a test waiting for one will time out.

Creation is the plain case and emits `environment.created`.